`anthropic-beta: ce-connectors-2026-09-16` is the beta header that every List Connectors request in the Claude API must include. Without it, the endpoint returns 404, exactly as if it did not exist. The example request sends it along with a version header and a bearer key:

```bash
curl https://api.anthropic.com/v1/organizations/connectors \
    -H 'anthropic-version: 2026-10-21' \
    -H 'anthropic-beta: ce-connectors-2026-09-16' \
    -H "Authorization: Bearer $ANTHROPIC_API_KEY"
```

List Connectors lists the remote MCP servers an organization has added. It is for Claude Enterprise organizations only, not Claude Platform (Claude Console) organizations or those with HIPAA readiness enabled.